**Q: Our app already manages the MCP connections that a plugin declares. Can we get the plugin's skills and commands without the SDK also reading its MCP setup?**

Set `skipMcpDiscovery: true` on that plugin's `SdkPluginConfig` in the TypeScript Agent SDK. The option is intended for applications that own the plugin's MCP connections.

```typescript
plugins: [
  { type: "local", path: "./my-plugin", skipMcpDiscovery: true }
];
```

With the flag on, the SDK still loads the plugin's skills, hooks, agents and commands. It does not read the plugin's `.mcp.json` file or the `mcpServers` entry in its manifest. The field is an optional boolean on each plugin's config object, so you can set it for one plugin and omit it for the others.